**Do I really need to attach the playbook and template again for every NDA that comes in?**

No. After you add the folder holding your NDA playbook and standard mutual template as the working folder in Claude Cowork (click **+ Add folder** in the Claude desktop app and select it), save it as a project. The playbook and template are then loaded once, and every inbound NDA runs against the same project knowledge. Besides sparing you the repeated setup, this means the NDA you triage on Monday and the one you triage on Friday are measured against the same reference documents.